Who manages the Claude offering: Google or Anthropic? A contractor adding product descriptions to a handmade ceramics marketplace learns that this question decides which library her .NET project needs, even though both answers involve Google Cloud.

The Anthropic C# SDK covers the two offerings with separate NuGet packages. For Claude Models on Google Cloud (Google managed), the package is `Anthropic.Vertex`. For Claude Models on Google Cloud (Anthropic managed), the package is `Anthropic.GoogleCloud`, and the client is `AnthropicGoogleCloudClient`. That client is in beta.

The marketplace's owner confirms the Anthropic-managed offering, so the contractor installs `Anthropic.GoogleCloud` and sets the workspace. She can put `WorkspaceId` on a `GoogleCloudClientOptions` value, which is optional, or set the `ANTHROPIC_GOOGLE_CLOUD_WORKSPACE_ID` environment variable. Had the owner said Google managed, `Anthropic.Vertex` would have been the package to add.